**Q: I'm new to running a company-wide AI rollout, and I'm nervous about the people who don't want to touch it. How did Jamf talk to skeptics when it introduced Claude?**

Jamf's internal campaign for its Claude Enterprise rollout, called "Work on What Matters," uses a four-persona framework to meet employees at their readiness level. Skeptics get a deliberately low-stakes message: "You don't have to overhaul anything. Just try automating one thing you'd rather not do." The request is for a single task that the employee already dislikes. Anthropic's case study on Jamf reports that adoption reached employees who were initially skeptical, with communications drafting as the most common trigger for conversion.